**Q: With chat-style APIs I've always done strict request, response, request. Is Claude Managed Agents (beta) the same, one `user.message` in flight at a time?**

No. Managed Agents has message queuing: the server queues user events and processes them in order, so you can send the next `user.message` before the previous one has been answered.

Two states are excluded. One is `stop_reason: requires_action`, when a call is waiting on your client. The other is `budget_reached`, when the session is paused at its budget. A `user.message` sent in either state gets a 400. There is one relaxation: with async tools, a session that is waiting on your client usually accepts the message.